AI-powered security analysis of Rapid7 data can be carried out through SQL query tools that run against a local DuckDB database. That database is filled with two kinds of data, vulnerability data and asset data, both fetched from the Rapid7 Bulk Export API. The Claude marketplace plugin that makes the API connection, performs the DuckDB load and exposes the query tools is called Rapid7 Bulk Export.